**Prompt review: asking Claude to explain a spreadsheet before extending it**

"Understand and extend an inherited spreadsheet" is a 15-minute Finance use case on Claude Academy. It targets files with hidden complexity (chained formulas, assumptions scattered over tabs, undocumented cascades) and aims to add new data while keeping the original logic. Its sample prompt repays a close reading.

> There's a Legend tab with some basics, and a few cell comments on formulas. Can you read through those, then help me understand the rest?

This opening names the documentation already in the SaaS revenue model. Claude reads such material together with the formulas of an uploaded file and explains what it finds.

> How the four tabs connect to each other
> What the seasonality adjustment and CAC Payback formulas are actually doing
> Anything important that isn't documented

The three questions cover structure, specific formulas and gaps. The last one produced real findings in the example. Claude reported that averaging beginning and ending customer counts captures partial revenue from customers acquired mid-quarter, that a lag in headcount represents hiring delay, and that `MAX(Operating Income, 0)` keeps taxes from going negative on a loss.

> And add comments explaining any complex formulas. Then extend the model through Q3 2026, following Marcus's patterns.

Together with a request for visual elements such as data bars, these lines come last, after the questions about how the model works. Asking for comments uses Claude's ability to annotate the file: it can explain formulas, document assumptions and flag unclear logic in the cells, leaving a marked-up spreadsheet alongside the written explanation. Marcus is the model's original author.